Hoping to reproduce Anthropic's results on showing an agent the elapsed time, the developer of a solar-installer permitting assistant needs to know which settings to copy. The experiments ran on September 24, 2026, with Claude Opus 5.5 on the Claude API. They used the default adaptive thinking, kept the production safety classifiers on, and set `max_tokens` to 128,000 with streaming. The technique itself, a sentence saying that time matters plus a clock such as `[elapsed 252s]` before every request, was tested at `medium` effort, which is the default for Claude Opus 5.5. A single agent at `low` effort ran as a comparison.

The timer's starting point deserves attention. In those runs the clock started at the first token of the first response rather than at the start of the task, so a timer started when the task is submitted differs from the measured setup.